Grab chose Claude for its Merchant AI Assistant after evaluating multiple AI models, and tone was one factor that carried particular weight. Anthropic's case study says Claude's ability to maintain an authentic and empathetic human tone when engaging with Grab's wide range of users was especially important. The case study makes this claim about Claude in Grab's deployment without naming a model version.